# Design note: incremental sync of Claude Academy progress

**Context.** A training dashboard at a Claude Enterprise organization keeps a local copy of Claude Academy enrollments, read from the Claude API's `GET /v1/organizations/academy/enrollments` with an Admin API key scoped to `read:academy`. The endpoint is closed to Claude Console organizations and to those with HIPAA readiness enabled. The goal is to fetch only what changed since the last run.

**Change signal.** The job relies on `updated_at`, which holds the latest of three moments: when Claude Academy recorded the enrollment, the last change to `status` or `badge_issued_at`, and when the member moved the enrollment to this organization.

**Query.** Four filters accept RFC 3339 timestamps and can be combined: `updated_at[gt]`, `updated_at[gte]`, `updated_at[lt]` and `updated_at[lte]`. They go together with `order_by=updated_at`. In Python with `requests`:

```python
params = {"order_by": "updated_at", "order": "asc", "limit": 1000,
          "updated_at[gte]": last_sync}
url = "https://api.anthropic.com/v1/organizations/academy/enrollments"
while True:
    body = requests.get(url, params=params, headers=headers).json()
    for e in body["data"]:
        store[e["id"]] = e
    if body["next_page"] is None:
        break
    params["page"] = body["next_page"]
```

The loop asks for the maximum of 1000 items per page instead of the default 20, and passes each `next_page` token back as `page`.

**Overlap.** `[gte]` and `[gt]` also return enrollments updated slightly before the given timestamp, so consecutive runs can see the same record. Writing by `id` makes a repeat harmless.

**Removals.** An enrollment can leave the list without notice, for instance when its member leaves the organization or deletes their Claude Academy data. A filtered query cannot return a record that is no longer listed, so a periodic unfiltered pass compares IDs and drops local rows that are missing.